**Q: What label goes on legal-clinic plugin drafts? Exact wording, please.**

The label is:

```
[AI-ASSISTED DRAFT — requires student analysis and attorney review]
```

It comes from the output safeguards that the `cold-start-interview` skill writes into the config of the legal-clinic plugin, in Anthropic's anthropics/claude-for-legal repository. Those safeguards are standards applied by every skill in the plugin, and they specify this label for every output. The same safeguards call for ethical reminders calibrated to the task at hand. The example given is that outputs of `/draft`, the plugin's drafting command, remind users about ABA Formal Op. 512 supervision requirements.